**Q: I'm new to this. What does the content-strategy skill's boutique example do with a product that sells fine but isn't the star?**

It files the product under "Hold steady". In the retail boutique example for the content-strategy skill in Anthropic's Small Business plugin, that product is high-waisted denim, the sample vintage clothing shop's third-ranked category at USD 9,800, or 14% of revenue. The brief calls it a "solid performer" and advises: "Maintain weekly rotation in feed; don't over-index." In plain terms, denim keeps its regular weekly appearance in the shop's feed without getting outsized attention. The heavy promotion in that brief goes to vintage leather jackets and 90s band tees, which appear under "Push hard (next 30 days)".